**For a post-mortem I need everything one Claude Managed Agents thread has done so far, with timestamps. Streaming seems like the wrong tool. What's the right one?**

You're right about streaming: a thread's stream doesn't replay earlier events. For a complete history in Claude Managed Agents (beta), list the events of the session thread, which is the thread that one agent of a multiagent session works in. In the Python SDK:

```python
for event in client.beta.sessions.threads.events.list(
    thread.id,
    session_id=session.id,
):
    print(f"[{event.type}] {event.processed_at}")
```

The thread ID is the first argument and the session ID goes in `session_id`. The loop prints each past event's `type` next to its `processed_at` value. If you don't have the thread yet, `client.beta.sessions.threads.list(session.id)` returns all threads in the session.